**Who picks the cached block when nothing is annotated?**

Suppose a Claude API request has prompt caching turned on, yet none of its content blocks carries a cache marker. Something still has to determine which block is cached, and here the API does it: it takes whichever cacheable block comes last in the request. A developer gets this behavior by putting `cache_control={"type": "ephemeral"}` among the top-level arguments of `client.messages.create` in the Python SDK, alongside `model`, `max_tokens` and `messages`. The name for this arrangement is automatic caching, and it differs from manual caching, where the developer marks particular blocks.